**Letting a Managed Agents agent use tools without confirmation**

An agent that debugs code has to run shell commands, read and edit files, and search through a directory. Claude Managed Agents covers this with one built-in set of tools (bash, read, write, edit, glob and grep, plus web_fetch and web_search) whose type identifier is `agent_toolset_20260401`. When the agent should call them with no confirmation round trip, the setting to use is a `permission_policy` of type `always_allow`. The Python entry below belongs in the `tools` list passed when the agent is created.

```python
toolset = {
    "type": "agent_toolset_20260401",
    "default_config": {
        "enabled": True,
        "permission_policy": {"type": "always_allow"},
    },
}
```